**Telling the sandbox chart which cluster it is on**

A team whose Kubernetes cluster is neither GKE, Amazon EKS nor Azure Kubernetes Service (AKS) can still install self-hosted Claude Managed Agents. It supplies a RuntimeClass for gVisor or another sandboxed runtime and records the name in `runtimeClass.name`. Like EKS and AKS clusters, it must also run the upstream Agent Sandbox controller with extensions and enforce NetworkPolicy through its network plugin. In `cma-values.yaml`, that team sets `platform` to `generic`, while EKS uses `eks` and AKS uses `aks`.